Listeners of an internet radio station can chat with a virtual DJ built on the Claude API. The developer has a function that looks up what is on air, labeled only "helper for data", and is unsure what will cause it to be called.

In Claude tool use, Claude determines when to call a tool from two things: what the user requested and how the tool is described. The description should therefore state what the function does:

```python
{
    "name": "get_now_playing",
    "description": "Get the song currently playing on a given channel.",
    "input_schema": {
        "type": "object",
        "properties": {"channel": {"type": "string", "description": "Channel name, e.g. Jazz"}},
        "required": ["channel"],
    },
}
```

When Claude does call a tool, it returns a structured call. This function is a client tool, so the station's application executes that call. For a server tool such as `web_search`, Anthropic executes it.